The label `(plugin:plugin-name:utils)` beside the command `/helper` in Claude Code indicates a file at `commands/utils/helper.md` inside a plugin called plugin-name. A file placed at the top level, such as `commands/foo.md`, yields `/foo` with the shorter label `(plugin:plugin-name)`. Both commands are picked up through automatic discovery, which the plugin-dev plugin's command-development skill ties to the plugin's `commands/` directory.